An onboarding coordinator notices that new hires get into Claude differently than they did last month. She asks IT whether the way accounts are set up through company login was changed, and what the setting used to be.

IT can answer from the Claude Compliance API. The activity type `org_sso_provisioning_mode_changed` records a change to the organization's single sign-on (SSO) provisioning mode:

```
GET /v1/compliance/activities?activity_types[]=org_sso_provisioning_mode_changed
```

`previous_mode` holds the mode before the change and `new_mode` holds the mode after it. Example values are "LOGIN_ONLY", "JIT_PERMISSIVE", "JIT_ADVANCED", "SCIM_PERMISSIVE" and "SCIM_ADVANCED". Both fields are optional, nullable strings, and those five values are examples, so a script that reads them should accept a missing value, a null or another string without failing.